Hana, an administrator at an accounting practice, has read the warning that Windows can delete `C:\Users\<user>\AppData\Local\Packages\Claude_pzs8sxrjxfjjc` during a package swap, and wonders whether any laptop is safe to touch.

For replacing the standard Claude Desktop on third-party (3P) package with the same-version offline package, a device may go ahead when three things hold: its Windows build is 22000 or later, she can look in every user's profile, and nobody has a `Claude-3p` folder under `Claude_pzs8sxrjxfjjc\LocalCache\Local` or `Claude_pzs8sxrjxfjjc\LocalCache\Roaming`.

On such a device, the 3P conversations and settings live in `C:\Users\<user>\AppData\Local\Claude-3p`, outside the folder at risk. The `Claude_pzs8sxrjxfjjc` folder may still contain data from Claude Desktop used outside 3P. The backup step, which comes before removal, covers its `LocalCache` folder.